**`@mcp.prompt()` in the MCP Python SDK**

`@mcp.prompt()` is the line that turns a Python function into a prompt, which is a saved message an MCP server offers to its users. It goes directly above the function definition:

```python
@mcp.prompt()
def book_team_meeting(day: str) -> str:
```

The function below it returns the message that people would otherwise type themselves, and it takes one parameter for each part of that message that changes. In this example only the date changes, so `day` is the single parameter.